Roughly 60% of their work involved AI, engineers reported in Anthropic's internal studies, and they described significant productivity gains from it. Those same engineers said that only a small fraction of their tasks could be fully delegated. Anthropic's explanation is that working effectively with AI depends on people participating actively, which dissolves the seeming contradiction. Its 2026 Agentic Coding Trends Report discusses the finding under the heading "The collaboration paradox."